Programs, the Claude Console settings page at platform.claude.com/settings/programs, holds the **Enterprise Frontier Safeguards** card. An Organization Admin clicks **Accept terms** on that card to get access to Enterprise Frontier Safeguards (EFS), a beta on Claude Platform. The button doesn't always appear there. In that case the admin signs in to the Verification Portal at portal.anthropic.com, selects the organization, and clicks **Accept terms** in the portal. Accepting also turns on the Compliance API for the organization and for other eligible organizations linked to its portal profile.